**Q: Can someone show me a template for asking Claude to pick the best documents from my retrieval results?**

This is a typical structure for a re-ranking prompt, the prompt that asks Claude to reorder search results by relevance. It comes from the Claude Academy course "Claude with Amazon Bedrock":

```
You are tasked with finding the documents most relevant to a user's question.

<user_question>
What happened with INC-2023-Q4-011?
</user_question>

Here are documents that may be relevant:
<documents>
<document>Section 10...</document>
<document>Section 2...</document>
<document>Section 7...</document>
<document>Section 6...</document>
</documents>

Return the 3 most relevant docs, in order of decreasing relevance.
```

The opening sentence states the task. The question sits inside `<user_question>` tags, and each candidate gets its own `<document>` tag within the enclosing `<documents>` tags. The last line says how many documents to return and in what order.